Picture a tool loop written to handle a single call per turn, for example one `send_email` at a time. The Claude API's default does not match that design, because Claude may ask for several tools in the same response. Capping each response at no more than one tool takes a boolean added to whichever `tool_choice` value the request uses: `disable_parallel_tool_use`. The example uses type `any`, which Claude Opus 5 accepts and Claude Opus 5.5 rejects.

```json
"tool_choice": {"type": "any", "disable_parallel_tool_use": true}
```